`scv.read` and `sc.read_h5ad` are the two loaders in the veloVI workflow of the scvi-tools skill in Anthropic's bio-research plugin, where `scv` is scvelo and `sc` is scanpy. The first opens a velocyto loom file and the second opens kb-python output. Counts are held in `adata.layers["spliced"]` and `adata.layers["unspliced"]`. If the loom file and a processed h5ad exist separately, `scv.utils.merge` adds the velocity data to the processed object.

```python
# Load loom file from velocyto
adata = scv.read("velocyto_output.loom")

# Or load from kb-python
adata = sc.read_h5ad("adata.h5ad")

# If you have separate loom and h5ad
ldata = scv.read("velocyto.loom")
adata = sc.read_h5ad("processed.h5ad")
adata = scv.utils.merge(adata, ldata)
```